**What `fallbacks: "default"` gives up**

`fallbacks: "default"` turns on Claude API server-side fallback without a list of models from you, and per-entry `speed` is unavailable in that form. No entry can be marked `"standard"`, `"fast"` or `null`. Attempts follow the general rule instead: fast if the request sets `speed: "fast"` and you have fast mode with room on the fallback model, standard otherwise. Name the fallback models explicitly when you need control over their speed.